An accountant at an architecture practice paid a large yearly bill for Claude months ago and is puzzled by the further invoices that keep arriving. He suspects double billing. The practice signed through Anthropic's sales team, and its settings list Chat and Chat + Claude Code seats.

Those are legacy seat types on usage-based Claude Enterprise plans, and their billing has two separate parts. Seat fees are billed annually, which explains the yearly charge. Usage, meaning the tokens that people actually consume, is billed separately from seat fees at API rates. On a sales-assisted plan such as this one, usage is billed in arrears, after it has happened, on a monthly invoice. To put a ceiling on those invoices, an Owner can set spend limits in Organization settings > Usage.